The knowledge graph in Hebbia, a financial services AI platform powered by Claude, connects a firm's structured and unstructured data. The data types it covers include CRM, portfolio, financials, filings, and documents. Hebbia's Claude Marketplace listing also claims that Hebbia has the largest set of financial data integrations on the market.